**Q: I figured `forceLoginOrgUUID` would only affect new logins, but Claude Code now exits at startup for a developer who was already signed in to a second claude.ai organization. Can we allow that one?**

The check covers existing claude.ai logins too. With `forceLoginOrgUUID` set, Claude Code reports an error when someone logs in to an unlisted organization, and it exits at startup if the claude.ai credential in use belongs to one, including a login already on the machine. To keep that login working, make the setting an array in managed settings and add the second organization's ID:

```json
{
  "forceLoginOrgUUID": [
    "xxxxxxxx-xxxx-xxxx-xxxx-xxxxxxxxxxxx",
    "yyyyyyyy-yyyy-yyyy-yyyy-yyyyyyyyyyyy"
  ]
}
```